**The download link for a Claude data export**

The download link is how a Claude data export reaches the user. After the export has been processed, Claude emails the link to the address associated with the account. Generating the export can take a little time, so a small delay is possible. The link does not work on its own: the user must be signed in to that Claude account to download the data with it.